**Q: I keep seeing "text to SQL" mentioned alongside Claude. What does it mean, and why would Claude be any good at it?**

Text to SQL is a natural language processing task. A person writes a query in ordinary, human-readable words, and the system converts it into a structured SQL query that a database can run. The result is that people interact with the database in natural language instead of writing SQL themselves.

The Claude Cookbook guide "Text to SQL with Claude" (published September 23, 2024, with code that uses `claude-sonnet-5-5`) gives three reasons Claude suits the job: it can understand context, it can interpret complex queries, and it can generate accurate SQL statements. That guide concentrates on using Claude to build a robust Text to SQL system.